**Our config layer always serializes every option, defaults included. Problem?** It writes `temperature`, `top_p` and `top_k` into each Claude request body even when nobody changed them. I assumed untouched values are harmless.

They aren't harmless under Claude API version `2026-10-21`. The API returns a 400 error whenever one of those three sampling parameters is present, and a default value gets the same rejection as a custom one. Change the serializer so the keys are left out entirely, in both Messages requests and Message Batch requests:

```json
{
  "model": "claude-opus-5-6",
  "max_tokens": 1024,
  "messages": [{"role": "user", "content": "Hello, Claude"}]
}
```

A request like this samples with the defaults, including a `temperature` of 1.0, exactly as a `2023-06-01` request does when it omits the parameters.